**Will searching Claude Enterprise members for jane+hiring@example.com miss the account if she was added as jane@example.com?**

It will find her. The Admin API's `GET /v1/organizations/users` endpoint accepts an `email` filter for looking up a specific Claude Enterprise member, and the match tolerates common variants of the same address. A plus-tagged address such as `jane+hiring@example.com` matches `jane@example.com`. Letter case is ignored as well. The call needs the `read:members` scope on your Enterprise Admin API key.

In the Python SDK, the lookup is the list call with the filter added:

```python
import anthropic

client = anthropic.Anthropic()

users = client.organization.users.list(email="jane@example.com")

for user in users:
    print(f"{user.id}: {user.email} ({user.role})")
```